A small agency builds agents for several podcast producers from one shared template. The template adds the same serving-geography setting to every agent, whichever Claude model the project uses. One new agent is rejected with a 400 error, while the others save normally.

In Claude Managed Agents, that setting is `inference_geo`, a field in the `model` object that pins where the agent's model requests are served:

```json
{"id": "claude-opus-5-6", "inference_geo": "us"}
```

Setting `inference_geo` on a model that doesn't support geographic inference pinning returns a 400. A valid value (`"us"` or `"global"`) doesn't avoid the error when the model itself lacks support, so the model ID is worth checking first.

The agency has two ways forward. It can move that agent to a model that supports pinning, or it can make the field optional in the template and leave it out. Without the field, each model request follows the workspace's default inference geo when it is served.